**A score jump that came with a pile of timeouts**

Round 3 of tuning a Claude-powered app against a fixed eval posts a very different score, but the run also timed out far more often than the baseline did. Eval hill-climbing does not accept that number as a comparable data point. A grossly different error profile makes the round void, and the remedy is a rerun. The same reasoning covers retries and served-model mismatches. All three signals are kept per round in `errors.jsonl`.